Public scores for a newly released model reveal little about how it handles a particular scientist's tasks. A personal, repeatable benchmark answers that question within minutes, and it works alongside a decision, made ahead of time, about what to do once AI improves at those tasks. Claude Academy's AI Fluency for Scientists (beta) teaches this in "Set benchmarks for the progress that matters to you".